**Q: I'm writing the receiving end for listener alerts in the email-agent demo. What shape is the object I get, and what if the listener sets no priority?**

In the email-agent demo of Anthropic's claude-agent-sdk-demos repository, a listener (a TypeScript script that reacts to email events) calls `context.notify(message, options)`. That invokes the notification callback given to the `ListenersManager` constructor, provided one was passed, with this object:

```typescript
{
  type: "listener_notification",
  listenerId: listenerConfig.id,
  listenerName: listenerConfig.name,
  priority: options?.priority || "normal",
  message,
  timestamp: new Date().toISOString()
}
```

The ID and name come from the listener's own config, and `timestamp` is an ISO-format string. The `priority` option accepts `"low"`, `"normal"` or `"high"`, and it defaults to `"normal"` when the options don't set one.